`tasks/cancel` returned a task object in the Model Context Protocol (MCP) `2025-11-25` design, describing the task's state immediately after the cancellation attempt. SEP-2663, the Tasks Extension proposal created 2026-04-27, cuts that response down to an acknowledgment. In many applications cancellation is asynchronous, with a separate worker deciding whether and when to honor it, so the request works as a signal and not as a state query. SEP-2663 is Final and preserved as a historical record; the current MCP specification is authoritative.